# Code Review: Null Handling in a Python Leaf Builder

This Python draft selects fields from an Activity Feed event to rebuild a version `0x02` leaf of the Access Transparency transparency log, a beta feature of the Claude Compliance API. A leaf is the log's record of one event, and its hash matches only if every byte is reproduced.

```python
def fields(event):
    leaf = {k: event.get(k) or None for k in (
        "id", "type", "created_at", "accessed_at", "organization_id",
        "organization_uuid", "workspace_id", "accessor_department",
        "reason_code")}
    leaf["reason_code"] = leaf["reason_code"].lower()
    leaf["user_profile_id"] = event.get("user_profile_id")
    leaf["actor"] = event.get("actor")
    rd = event.get("resource_details") or {}
    leaf["resource_details"] = {
        "type": rd.get("type"), "id": rd.get("id"), "parent": None}
    return leaf
```

**What is right.** Naming the fields explicitly drops `workspace_uuid` and `transparency_log_leaf_index`, which belong to no leaf field set and must be ignored.

**`or None` erases empty strings.** A required field becomes `null` when the event omits it or serves `null`. An empty string is a different value and must survive, so use plain `event.get(k)`.

**`.lower()` alters a value.** Strings enter the leaf byte for byte as served, including `reason_code` and both timestamps. Delete the line.

**`user_profile_id` can end up `null`.** It is optional, and an optional field is never `null` in a leaf. Add the key only when the served value is a string, the empty string included. Leave it out when the value is missing or `null`, and reject the event when it is any other JSON value.

**`actor` is copied wholesale.** When present, it needs exactly `type` and `email_address`, with `email_address` always `null`.

**A missing `resource_details` becomes an object of nulls.** Many access events carry no `resource_details`. If either nested object is omitted or `null`, the whole value is `null`:

```python
rd = event.get("resource_details")
leaf["resource_details"] = None if rd is None else {
    "type": rd.get("type"), "id": rd.get("id"), "parent": None}
```